**Troubleshooting: a Claude Fable 5.1 agent waits for "continue"**

**Symptom.** A background agent built on Claude Fable 5.1 finishes its turn with "Next, I'll …" or "Shall I apply this?", although the request already covered that step. Nothing more happens until someone answers "go ahead" or "continue".

**Cause.** Without a prompt that tells it to finish, Claude Fable 5.1 sometimes narrates a step or seeks approval for it. That behavior fits human-in-the-loop work such as pair programming, but it leaves the model's long-horizon capability underused.

**Fix.** Add Anthropic's autonomy block, a system prompt passage for unattended runs. It opens as follows, and the opening should stay unedited because the statement that the user isn't watching does much of the work:

```text
You are operating autonomously. The user is not watching in real time and cannot answer questions mid-task, so asking 'Want me to…?' or 'Shall I…?' will block the work.
```

A later paragraph of the block addresses the symptom directly:

```text
Before ending your turn, check your last paragraph. If it is a plan, an analysis, a question, a list of next steps, or a promise about work you have not done ('I'll…', 'let me know when…'), do that work now with tool calls. That includes retrying after errors and gathering missing information yourself. Do not stop because the context or session is long. End your turn only when the task is complete or you are blocked on input only the user can provide.
```

**If the stop is really an answer.** Check what the user wrote. The block makes an exception for a question, a problem description, or thinking out loud. In those cases the model is told to report its findings and stop, and to hold any fix until the user requests one. Such a stop is intended.